Xvfb underpins the screen in the computing environment for Claude's computer use tool (`computer_toolset_20260801`). The environment includes a virtual X11 display server that uses Xvfb to render the desktop interface. Claude receives that rendered desktop in the form of screenshots and controls it with mouse and keyboard actions, which the developer's application carries out. The display is one part of the sandbox, alongside the Linux desktop, applications, tool implementations and agent loop.